Event types in a Claude Messages API stream, such as `message_start`, `content_block_delta`, `ping` and `message_stop`, name the kind of data that each server-sent event carries. The set is open: new event types may be added, in accordance with the Claude API versioning policy. Code that consumes a stream should therefore handle unknown event types gracefully, including names that did not exist when the code was written.